**I maintain a Claude Code plugin that shouldn't be switched on until a user chooses it. Can I ship it off by default?**

Yes. Claude Code 2.1.154 (May 28, 2026) let plugins declare `defaultEnabled: false`, either in `plugin.json` or in a marketplace entry. In `plugin.json` the field looks like this, alongside your other fields:

```json
{
  "defaultEnabled": false
}
```

Users then turn the plugin on with the `/plugin` command or with `claude plugin enable`. One exception matters for maintainers: dependencies of enabled plugins were still enabled automatically. If another plugin that a user has enabled depends on yours, yours gets enabled through that dependency even though it declares `defaultEnabled: false`.